`stamp` is a field in each entry of `claude-lock.json`, the lockfile of `ant apply` (`ant` CLI 1.30.0 or later). For Claude API resources other than agents and skills, it records the `updated_at` timestamp, which the command compares to spot an edit made outside your files. Agents and skills are checked differently: their recorded version is compared with the current version. Neither check is about edits to the files themselves. Those are detected through `hash`, a fingerprint of what the command last sent.